The "Python functions" example shows a routing workflow from start to finish in a video script generator built with the Claude API. A user enters "Python functions" as the topic, and the server asks Claude to assign it to one of the predefined genres. In this example, the categorization call comes back with the assistant message "Educational". The server then sends Claude the educational prompt template for that topic, which generates the actual script.